**First day on a Python project that uses Claude through Claude Platform on AWS. Which package do I install, and what do I import?**

Install the `anthropic` package with its `aws` extra, then import the `AnthropicAWS` client:

```bash
pip install -U "anthropic[aws]"
```

```python
from anthropic import AnthropicAWS
```

The install can stop with a PEP 668 error, `externally-managed-environment`. That happens with Homebrew Python on macOS and with other externally managed Python environments. The fix is to create a virtual environment, activate it, and run the install again inside it:

```bash
python3 -m venv .venv && source .venv/bin/activate
pip install -U "anthropic[aws]"
```

`AnthropicAWS` is the Python SDK client for Claude Platform on AWS, and it is currently in beta.